# Two workloads on Claude Opus 5.5, two ways to hold the prompt cache

Prompt caching on the Claude API keeps a request's repeated prefix for 5 minutes or 1 hour. A third approach sends keep-alive requests, with `max_tokens: 1`, that refresh the 5-minute entry while a session is idle.

The longer duration charges more up front. Per million tokens at list price, Claude Opus 5.5 bills $5 USD for a 5-minute write, $8 for a 1-hour write, and $0.20 for a read, alongside $4 input and $20 output. Claude Sonnet 5.5 bills $2.50, $4, and $0.10, alongside $2 input and $10 output. Read prices are model-specific. In return, the 1-hour duration steadies the bill: in Anthropic's triage job on Claude Sonnet 5 it held at $0.70 to $0.71 USD per session from 0% to 10% of turns paused, while the 5-minute duration climbed from $0.60 to $0.99.

**Workload one: a coding assistant that is occasionally left idle.** Between 5% and 10% of turns follow a break. At those shares, keep-alive requests on Claude Opus 5.5 came in 8% to 18% below the 1-hour duration, about 10% to 15% with between-session noise removed. The result does not carry backward: Claude Opus 5 showed no measurable gap, and both it and Claude Sonnet 5 should use the 1-hour duration.

**Workload two: a tutor whose student works 20 minutes before each message.** Here keep-alive requests lose. On Claude Opus 5.5 they cost 9% to 10% more than the 1-hour duration at 20-minute gaps, 4% to 6% more at 6 minutes, and 56% to 58% more at 45 minutes. Claude Sonnet 5 and Claude Opus 5 also paid more once every turn followed 6 minutes or longer.